# Questions and answers on the `performance-insights` skill

**Where does the skill live?**
It is the file `merchant-agent/skills/performance-insights/SKILL.md` in Anthropic's GitHub repository anthropics/commerce-agents, and it belongs to the merchant agent, which staff use to run the back office.

**When does it apply, and when not?**
It applies to questions that go beyond the business snapshot: the reason a metric moved, the segment behind the move, pace against a comparable, progress toward stated goals, and breakdowns of sales, traffic, conversion or equivalent measures. It is unnecessary when headline figures and the prior-period change in the snapshot are enough.

**Does the agent start by looking for a cause?**
No. The skill has it say first what moved, by how much and against which baseline, and then confirm that the movement is real. When a partial period, a gap in the series or an unusual baseline explains it, the agent is to say so and go no further. Otherwise it queries by segment, names the segment responsible for most of the movement with its share, and distinguishes a lower level from a cheaper mix in a falling average when the series show which.

**What about a segment's share week by week?**
That requires arithmetic over whole series, as does measuring how closely two metrics track each other, and a ranking on a ratio belongs to the same group of questions. The skill routes these to `run_analysis` when that tool is present, and its findings are quoted without being recomputed.

**Can two periods of one metric both be displayed?**
Not in `present_metrics`. Series differing only by period have the same name, and just the last one read can be shown. The current period is therefore queried last and presented, and the comparable's figures appear in the text with their period. Differently named series can both be shown.